Is there enough guidance? Is the text clear and efficient? Does it refrain from explaining too much? An author asks the first of these about Claude Haiku (fast, economical), the second about Claude Sonnet (balanced) and the third about Claude Opus (powerful reasoning). The questions differ because packaged instructions add to a model, so their results depend on which model is reading them. Together they form the testing considerations for an Agent Skill, which should be tried on each model that it is meant to run with.